Marcus leads support engineering at a small software firm. Before deploying his team's new agent, he asked for a setup check, and the report came back with cautions. Does that mean the app is broken?

According to the README of the Agent SDK Development Plugin (agent-sdk-dev), it does not. The plugin's verifier agents, `agent-sdk-verifier-py` for Python and `agent-sdk-verifier-ts` for TypeScript, check Claude Agent SDK applications for correct setup and best practices and give an overall status of PASS, PASS WITH WARNINGS or FAIL. The README states: "Warnings don't prevent functionality but indicate areas for improvement." Critical issues, the ones that do prevent functionality, are listed separately in the report.

Marcus should review the specific warnings in the report and then check the SDK documentation references that the report provides.